**A failed WSL policy status check doesn't end the session**

The policy status check for WSL (Windows Subsystem for Linux), in Claude Desktop 18.19841.0 or later, reports a problem without stopping work. Two conditions lead to a report: Claude Code answers that it doesn't apply the organization's Claude Desktop policy values, and a limit from that policy is missing from the managed settings that Claude Code applies instead. When both hold, the Code session continues and shows a message about the policy.